**Checks before reusing the async tools event loop**

Three questions matter before adopting the Python reference client for Claude Managed Agents async tools. Will turns overlap? The client supports a single turn at a time. Did another process create the session? The client is intended only for sessions created by the process running it. Does the agent use subagents? If so, a reconnect can lead the client to start a call from a subagent thread that has terminated. To discard such calls, add tracking of the `session.thread_status_terminated` event.